Yuki, a developer, has written a Claude add-on that helps immigration lawyers organize filings. Before posting it publicly, she wants it judged by the standard that Anthropic applies to its own legal tools.

She can do that with the QA command in the `legal-builder-hub` plugin from Anthropic's Claude for Legal repository:

```
/legal-builder-hub:skills-qa
```

Community legal skills go through this same design review as the first-party Claude for Legal plugins. The README's advice to anyone who builds for lawyers is to run the QA against their own skill before publishing, and it calls the review "the review a lawyer would do if they could read code."

The advice matters because nobody certifies community skills, according to the README, and a lawyer who installs Yuki's skill is running code with access to their matter files, practice profile and research connectors.